Priya runs a support team's Slack channel. Months ago a colleague asked Claude to post a recap there every Friday afternoon, and the timing no longer suits anyone. That colleague is on leave, and Priya assumes the recap is stuck until he returns.

She doesn't have to wait. In Claude Tag, a recurring job like this is a routine: standing work that Claude runs on a schedule, such as posting updates, watching a channel or following a pull request. Anyone in the channel can manage the channel's routines, including people who didn't create them. Priya can list them with `@Claude !scheduled`, and she can reschedule, pause or stop one by naming it and the change:

```text
@Claude disable the Friday rollup
```

To make a routine do different work, she asks Claude to stop it and then sets up a replacement from the channel where the results should post.